**One question, many countries or states**

Lawyers comparing how several countries or states treat the same issue can get one table in which each place has its own answer, labeled yes, no or conditional. Every cell carries a link to the law that supports it. All the user supplies is the question and the list of jurisdictions. In Anthropic's Claude for legal teams, this is the legal artifact (an editable template) headed "Compare the law across jurisdictions."